The team behind a home-renovation cost estimator has moved its experiments to a different Claude Console workspace. One developer runs `ant auth logout`, then `ant auth login`, expecting the browser to ask where to work. He lands in the old workspace.

The `ant` CLI stores each sign-in under a profile, and the profile keeps its organization and workspace for later sign-ins. Plain `ant auth logout` removes only the credentials and leaves those settings.

He has two options. One is to sign in under a new profile, which the sign-in creates and makes active:

```bash
ant auth login --profile work
```

As that profile's first sign-in, it lets him select a workspace in the browser, after the organization if he belongs to several. The other option is to change the existing profile's organization or workspace and then sign in again.